**Thinking of pausing Access Transparency for a while. When we come back, does our verifier start over on a fresh log?**

No. Re-enabling Access Transparency continues the same transparency log (beta), the signed, append-only record of your organization's Access Transparency events.

Nothing is deleted while you are disenrolled, either. The log remains readable through the same Compliance API endpoints under `https://api.anthropic.com/v1/compliance/transparency_log/`. It does not start returning the `404` that a valid key receives when it has no log to read: an organization that has stopped using Access Transparency still has its log served.